Marisol is the only designer at a small travel startup, so she also writes every button label and error message. Today she needs wording for the screen that appears when a user has no saved trips, and a second opinion on a payment failure message.

The Design plugin for Claude Cowork includes a skill for this, `/ux-copy`. It writes or reviews UX copy, meaning the text in an interface: microcopy, error messages, empty states and CTAs (calls to action). She adds the plugin and runs `/ux-copy` for the empty state and the error message. The same plugin covers much of her other work too: critique, design system management, UX writing, accessibility audits, research synthesis and dev handoff. Where an admin manages plugins, the Design plugin may not be available to her yet.